**Propagating an agent or skill edit to its dependents**

Suppose you edit a skill, and an agent that uses it should pick up the new version without a second command. That happens in a single run of `ant apply`, the `ant` CLI command (1.30.0 or later) that syncs Claude API resources with repository files, when the files refer to each other by relative path. The command pins each agent or skill reference to the version it has just applied.

```yaml
# frontmatter excerpt of agents/reviewer.md
skills:
  - ../skills/pr-summary
```

An object can hold a path too: a deployment's `resources` entry with `path` retains its other keys, `access` among them.